The inclusion proof response of the Access Transparency log (beta, Compliance API) is a JSON object with four fields, returned by `GET /v1/compliance/transparency_log/inclusion`.

```json
{
  "type": "transparency_log_inclusion_proof",
  "leaf_index": 41,
  "hashes": ["<base64>", "..."],
  "checkpoint": "<signed note>"
}
```

`type` never varies. `leaf_index` repeats the position sent in the request, and `hashes` lists base64 strings. `checkpoint` holds the latest signed checkpoint, the statement that commits to the log's entries so far, and the tree size is carried inside that string.